**Q: I've built agents before, so I'm looking for the dispatch layer. What handles tool calls in the anthropics/commerce-agents shopping agent, and how would my own version get plugged in?**

Look at `executor.py` in the `shopping_agent` package, under `shopping-agent/core`. It defines `ShoppingToolExecutor`, which has one handler per tool over the shared frame. The class is subclassed, and the subclass is passed on as `executor_class`.

The contracts for the tools themselves are kept in a separate module, `tools/registry.py`, in a fixed order, while `executor.py` holds the handlers. Like the rest of the core package in Anthropic's repository, it belongs to what the shopping agent's three paths agree on: the Messages API, the Claude Agent SDK and Managed Agents.